**If a person approves what an agent does, doesn't that cover the security risk? I assumed that was Anthropic's approach for its own agents.**

Anthropic says human approval is not enough by itself. Its piece "How Anthropic secures its agents" states that giving an agent real access means planning for three things: overreach, hijacking and misuse. Human approval alone won't catch all of them, according to the piece. For that reason Anthropic starts from what it calls a harder assumption, namely that any single layer can fail. The piece is listed under Agents on the Claude Resources page at claude.com/resources.